Luis, an office manager, knows that the travel server connected to his AI application includes a ready-made vacation planning routine. He chats about going to Barcelona in June and waits for the routine to start on its own. It never does, and he reports a bug.

Nothing is broken. The routine is a Model Context Protocol (MCP) prompt, a reusable template supplied by the server, and prompts are user-controlled. They require explicit invocation by the user and aren't triggered automatically. Tools are different, because the model decides when to call a tool.

Luis has to pick the prompt himself. How he does so depends on the application. Typical options are a slash command (typing "/" to see entries like `/plan-vacation`), a command palette, a dedicated button, or a context menu that suggests relevant prompts. He selects "Plan a vacation" and fills in its arguments.